**Briefing: Rakuten and Claude Fable 5**

**Publication.** Anthropic released "Working at the frontier: How Rakuten builds agents overnight with Claude Fable 5" on July 20, 2026. Its subject, Yusuke Kaji, is Rakuten's General Manager of AI for Business. He had tested Claude models since September 2024 and regarded Claude Fable 5 as a step change for long-running enterprise agents.

**Background.** Rakuten's use of Claude dates from March 2025 and covered AI features for millions of customers, agents across business functions, and software development sped up with Claude Code. According to Kaji, Anthropic's enterprise focus, leadership, and product taste led Rakuten to partner with it.

**Main gain.** Kaji called freedom from mid-run steering the biggest productivity win from Claude Fable 5. The absolute number of tasks continued to rise, but the ones that truly required a person stayed at a focusable level. He added that Rakuten's agents with memory recalled what had gone wrong in past sessions and avoided repeating it.

**Cost.** His team weighed intelligence against price by measuring task completion ratio next to cost per task. Fable 5 received the jobs where its added capability changed the result, and smaller models handled the remainder. In Kaji's view, less hand-holding, fewer tokens, and fewer wrong turns worked in Fable 5's favor.

**Next area of work.** At the time of publication Kaji was exploring agents that "coordinate or organize, more like a manager," aligning people and keeping the nuance usually lost between team members. He described agents as "systems around us," not as future colleagues or competitors.